**Get Agent (Amazon Bedrock)** is an endpoint in the beta Claude API that retrieves one Managed Agents agent on Amazon Bedrock. It uses the HTTP method GET, and its path ends with the identifier of the agent that you want:

```
GET /anthropic/v1/agents/{agent_id}
```

The `{agent_id}` placeholder is replaced with the agent's unique identifier. A successful call returns that single agent as a `BetaManagedAgentsBedrockAgent` object.